An IT administrator at a manufacturing company, Rashid is rolling out Claude Code, Anthropic's agentic coding tool, to several engineering groups. He would like the company to manage the tool's settings for them, and he has heard that such a feature exists but cannot work out how to switch it on.

The feature is enterprise managed settings, and Claude Code 2.0.68 added support for it. The release note gives one route to turning it on: "Contact your Anthropic account team to enable this feature."

Rashid's next step is therefore a message to his company's Anthropic account team asking them to enable enterprise managed settings. Version 2.0.68 brought the support into Claude Code, and the account team is the contact for having it enabled.